**How to set up a Claude Tag on-call agent**

These steps follow the setup that Anthropic's Continuous Integration (CI) team described in August 2026 for its own on-call agent, built on Claude Tag, the product that adds Claude to Slack channels.

1. Confirm the plan. A Claude Team or Claude Enterprise plan is required.
2. Have the organization owner add Claude to the on-call Slack channel via Claude Tag.
3. Have the organization owner help connect Claude in that channel to the appropriate connectors and GitHub repo, and set up Claude Code Remote.
4. Add Claude to the incident channel and instruct it to monitor for incidents and immediately triage.

**Access.** At Anthropic, Claude Tag runs under its own service account with access to the tools a CI engineer there needs, such as Datadog or Grafana. An administrator configured this one time for the channel. The team also has Claude watch other relevant channels that include Claude Tag as a member, which supplies context like service alerts, configuration changes and updates on PRs.

**Instructions.** The team writes standing instructions as skills in markdown files and commits them to a GitHub repository. Several teammates can then iterate on them, and changes are managed the way code changes are. The files hold routing instructions, policies and a log of lessons learned that forms part of a self-improvement loop.

**A starting point.** The CI team created a generalized on-call setup kit in GitHub. It converts a team's own incident history into triage playbooks and produces a read-only Claude that diagnoses, escalates and learns in the incident channel. A run against a fictional team's history can be watched in about ten minutes. The team said its own setup took hours, not days.